A home-renovation planner chats with Claude Mythos 5.2 over dozens of turns, relying on the prompt cache for the accumulated floor plans and notes. Choosing paint needs little thought; reworking the whole project sequence needs a lot. The developer's workaround is to pin the entire conversation to one high setting so the cache survives.

Per-message effort removes that compromise. Effort is the parameter that controls how many tokens Claude spends, and Claude Fable 5.2, Claude Mythos 5.2 and Claude Opus 5.6 can change it mid-conversation through a per-message `output_config`. Switching this way preserves the prompt cache.

The planner can stay at a lower level for light turns and raise it when the hard question arrives. Per-message effort is available on supported platforms only, so the developer should confirm that the deployment platform is one of them.